When a response holds several thinking blocks, each one may wait for its own reasoning to finish before any summary text appears. That pattern is how Claude Sonnet 5.6 and Claude Opus 5.6 work on the Claude API: their summaries don't stream while Claude thinks. A summary here means the shortened account of reasoning returned with `display: "summarized"`. Developers can't switch the delay off, because no request setting controls it.